A developer who wants users to discover the ready-made prompts on a Model Context Protocol (MCP) server, and then fetch one with their own values filled in, needs to implement prompt support on the client side. Discovery means asking the server for all of its available prompts. Fetching means requesting a single prompt along with values for its variables. Together these two abilities make up prompt functionality in an MCP client, and in Python they can be written as `list_prompts` and `get_prompt` methods.